The grader is the component used in step 4 of a prompt evaluation workflow for Claude, the step called Feed Through a Grader. It evaluates the quality of each response that Claude produced in the previous step. To do so, it examines two things together: the original question from the eval dataset and Claude's answer to that question. The grader is what supplies the workflow's objective scoring.